**A new model just posted great public scores. That means it'll be better for my lab's work, right?**

Not necessarily. The AI Fluency for Scientists (beta) course on Claude Academy points out that models are released often and that their public scores tell you little about your own work. It recommends a personal benchmark instead: a repeatable way to measure whether AI is improving at the tasks you care about. With one in place, you can find out within minutes whether a new model does your work better. In the course you build a five-task benchmark, and you also decide ahead of time what you will do when a model does improve.